Updates that change a Claude Managed Agents agent each add a version, and a Go program can walk through the whole history one entry at a time. The pattern has three steps: advance with `Next()`, read with `Current()`, then inspect `Err()` after leaving the loop. The iterator that supports these calls comes from the beta method `client.Beta.Agents.Versions.ListAutoPaging`, given the agent's ID and empty list params.

```go
count := 0
iter := client.Beta.Agents.Versions.ListAutoPaging(ctx, agent.ID, anthropic.BetaAgentVersionListParams{})
for iter.Next() {
    fmt.Println(iter.Current().Version)
    count++
}
if err := iter.Err(); err != nil {
    panic(err)
}
fmt.Printf("%d versions\n", count)
```